**Q: I'm new to the Claude API and confused by the curly braces in `GET /v1/tunnels/{tunnel_id}`. What do I actually put there? The tunnel's name?**

Put the tunnel's ID there, not its name. The braces mark a path parameter, a value that you substitute directly into the URL. Get Tunnel, the endpoint that fetches one MCP tunnel, has exactly one: `tunnel_id`, a string in the form `tnl_...`.

In a shell, you can store the ID in a variable, and the URL becomes:

```
https://api.anthropic.com/v1/tunnels/$TUNNEL_ID
```

The braces themselves don't go in the request. Get Tunnel is part of the Tunnels API, which is in research preview and may change without a deprecation period, so also send the required header `anthropic-beta: mcp-tunnels-2026-06-22`.